**The user message as an open channel**

Async tools are a beta capability of Claude Managed Agents, and requests that use them carry the beta header `managed-agents-2026-04-01`. In such a session the agent starts scripts, the scripts make tool calls, and both can stay open for many minutes. During that time the client has four kinds of action available: it can send a message, ask for a report, end work early, or reconnect. This passage covers the first.

The client sends a `user.message` event whenever it has something to say. There is no need to hold the message until the session goes idle, and the API also accepts one at `requires_action`. A few cases remain in which the API rejects a message, so the client has to handle that outcome.

Acceptance carries no promise about timing. The agent may read the message and respond while its scripts are still going, or it may get to it later, and the answer can be held up until a script produces output. When the response that contains the answer also starts a script or a wait, the client might never see that answer as an `agent.message` event.

A message carries words and decides nothing about a call. Typing "yes, go ahead" neither allows nor denies a call that waits for confirmation. A message also leaves calls open and scripts running, with an exception after some kinds of stop.

The channel matters most for custom tools, which the client's own code runs. A call has exactly one result, so a tool that is halfway through re-encoding a video library cannot report its progress through that call. The client sends "140 of 300 files finished" as a message instead. The primary thread reads it, including when a subagent made the call.